`CodeExecutionTool20260521Param` is a non-beta code execution tool param in the Anthropic Go SDK, used on `client.Messages.New`. It returns output as a `BashCodeExecutionToolResultBlock`. That block's `Content` is a union, so `b.Content.Type` has to be checked first. The type `"bash_code_execution_result"` marks a result with `Stdout` and `ReturnCode`, and any other type is an error with an `ErrorCode`.

```go
case anthropic.BashCodeExecutionToolResultBlock:
    if b.Content.Type == "bash_code_execution_result" {
        fmt.Println("stdout:", b.Content.Stdout, "exit:", b.Content.ReturnCode)
    } else {
        fmt.Println("error:", b.Content.ErrorCode)
    }
```